An operations manager at a logistics firm already uses Claude for daily writing and analysis, and she wonders whether she can also start the company's enterprise workflows from the same conversation instead of switching to another system. Her company runs those workflows on ServiceNow.

The Claude marketplace has a ServiceNow listing for this case. It describes a connector whose purpose is to "Trigger, automate, and orchestrate enterprise workflows." The link runs through ServiceNow Action Fabric, which the listing names as the route by which a user connects to ServiceNow directly in Claude. To begin, she opens the ServiceNow listing at claude.com/marketplace/plugins/servicenow and uses its Add to Claude button, which opens in a new tab.